"Manually approve" in the Cowork side panel of Claude in Chrome works without an upfront plan. Claude may ask a question or two to clarify what the user wants, then it begins work and asks for approval before each action. Every request offers three choices: Allow all for this website, Allow this time only, or Deny. This differs from the classic side panel, where Claude proposes a plan for approval before starting.